A webhook-driven worker for self-hosted Claude Managed Agents keeps processing its work queue after the HTTP response has gone out. The hosting process therefore has to keep running until that queue drain completes, and the drain has to be launched apart from the handler. Each SDK language has its own mechanism. Go starts a goroutine off `context.Background()`. TypeScript uses a detached promise. Python schedules your drain coroutine with `asyncio.create_task(drain())`, and holds on to the returned task when the web framework might garbage-collect it.